Help with planning steps, early warning of problems and adjustment to changing circumstances all depend on an agent knowing what success looks like. A lone task doesn't convey that, because it usually covers just one step of a larger aim, and starting and coordinating whatever follows stays with the person who assigned it. For this reason, people using the proactive agent Claude Duet get more ongoing help by telling it the overall goal instead of feeding it individual tasks in sequence.